**Q: Our admin says a setting is configured one way, but I want to know what is really being enforced. Can an API tell me?**

Yes. The Compliance API has an effective organization settings endpoint, `GET /v1/compliance/organizations/{org_uuid}/settings`. It reports the settings in force for one organization linked under your parent organization.

"Effective" means the resolved result after four things have been applied: regulatory restrictions (HIPAA is one example), feature-availability rules, defaults for the organization type, and dependencies between features. Because of those layers, the value you get back may not equal the value an administrator configured. When the two disagree, the endpoint's answer is the enforced one.